Even testing an OpenTelemetry destination is an Admin API sensitive action, a request that a Claude Console organization should send with an `org:admin` access token. Under `/v1/organizations`, the test is `POST /telemetry_destinations/{destination_id}/test`. Adding a destination is also sensitive and uses `POST /telemetry_destinations`, while changing or deleting one uses `POST` or `DELETE` on `/telemetry_destinations/{destination_id}`. Adding or removing a workspace on a destination qualifies too, through `POST` or `DELETE` on `/telemetry_destinations/{destination_id}/workspaces/{workspace_id}`.